A telecom architect for a manufacturer wants to set where staff may dial out: one policy company-wide, another for the Lisbon office, another for a single executive and another for a common area. The Zoom Phone API's Outbound Calling tag matches this layering. The Zoom plugin in Anthropic's knowledge-work-plugins repository counts 24 operations under it, because the same six operations repeat at each of four levels:

```
Account:      /phone/outbound_calling/...
Site:         /phone/sites/{siteId}/outbound_calling/...
User:         /phone/users/{userId}/outbound_calling/...
Common area:  /phone/common_areas/{commonAreaId}/outbound_calling/...
```

At every level, the six operations get and update countries and regions, and list, add, update and delete exception rules. The architect chooses a level through the path prefix, supplying `siteId`, `userId` or `commonAreaId` where required, and keeps the remainder of the path unchanged.